**The Claude Desktop bootstrap request**

The bootstrap request is the `GET` that Claude Desktop sends to `bootstrapUrl`, the address of an HTTPS endpoint your organization hosts to return each user's configuration as JSON. It carries `Authorization: Bearer <token>`, plus `If-None-Match` whenever the app holds a cached response. No particular path is required; the app requests whatever path `bootstrapUrl` contains. In request-headers mode, where configured headers stand in for per-user sign-in, the `Authorization` line is whatever those headers supply.

```http
GET /user/bootstrap HTTP/1.1
Host: YOUR_BOOTSTRAP_HOST
Authorization: Bearer eyJhbGciOiJSUzI1NiIs...
If-None-Match: "abc123"
```